**Headers combine in Claude Code's OTLP export, while endpoints override**

Adding authentication headers for a single telemetry signal in Claude Code doesn't discard the general ones, because the two sets are combined for that signal. Endpoints and protocols behave differently, with the signal-specific value used instead of the generic one. The merging applies to per-signal headers variables such as `OTEL_EXPORTER_OTLP_LOGS_HEADERS` and `OTEL_EXPORTER_OTLP_METRICS_HEADERS`, which join `OTEL_EXPORTER_OTLP_HEADERS`. A developer's per-signal headers are dropped instead, from v2.1.217, if an administrator's managed settings define the generic headers variable. Sessions whose collector comes from the Enterprise Admin Console fall outside that removal rule.